**Conversation history after a refusal: three repairs**

The conversation history sent to the Claude API determines whether refusals repeat. While it still holds a turn that was declined, the same model, whether `claude-opus-5-5` or another model with refusal and fallback support, keeps refusing later turns. Three repairs are available:

* Take the declined turn out of the history.
* Rephrase that turn.
* Continue the conversation on the model that answered the retry.